`MessageCreateParams` is the Anthropic Java SDK class that describes a message request to the Claude API. Its builder sets the token limit with `maxTokens()`, adds user text with `addUserMessage()`, and selects a model with `model()`. Passing the built object to `client.messages().create(params)` sends it and returns a `Message`:

```java
AnthropicClient client = AnthropicOkHttpClient.fromEnv();

MessageCreateParams params = MessageCreateParams.builder()
    .maxTokens(1024L)
    .addUserMessage("Hello, Claude")
    .model(Model.CLAUDE_OPUS_5_6)
    .build();

Message message = client.messages().create(params);
```